**Q: We switched "Let members request connectors" off last week and back on yesterday. My script watches the Compliance API for `connector_requests_opted_in` and caught neither change. Doesn't every flip of that switch log under that type?**

No. The switch produces a `connector_requests_opted_in` update only the first time it is turned on for the Claude organization. After that, turning it off or turning it on again is recorded as a change to `disabled_admin_request_types`, where the value `enable_connector` joins or leaves the list.

To follow the switch's full history through `GET /v1/compliance/activities`, have your script handle both update types in `ClaudeOrganizationSettingsUpdated` activities. Use `connector_requests_opted_in` for the initial opt-in, and check `disabled_admin_request_types` changes for `enable_connector` being added or removed to see the later toggles.